The agent ID that `client.Beta.Agents.New` returns in the Anthropic Go SDK identifies a persistent object in Claude Managed Agents. Because the agent persists, it is created once and its ID is stored. Every later `client.Beta.Sessions.New` call receives that same ID. The create call must stay out of the request path; in production it belongs in setup.

```go
// storedAgentID was saved during setup
params := anthropic.BetaSessionNewParams{
    Agent: anthropic.BetaSessionNewParamsAgentUnion{
        OfString: anthropic.String(storedAgentID),
    },
}
```